A deployment manifest that defines `AWS_DEFAULT_REGION` already gives a Bedrock client what the `anthropic` Python SDK 1.x requires. An env file, a Dockerfile or AWS profile config that provides a region serves equally well. In each of these setups, `AnthropicBedrock()` and `AsyncAnthropicBedrock()` continue to construct with no `aws_region=` argument. Only a client with no region from any source raises `ValueError`.

```python
client = AsyncAnthropicBedrock()  # region comes from the deployment
```